# Timestamps in Safety Cases: which one answers which question

Two time fields, `created_at` and `updated_at`, drive most work with Safety Cases, which Anthropic sends to an organization for investigation and response. A team can read and respond through the Safety Cases API, in beta as part of the Compliance API, or through Safety Case files that Anthropic can write to a bucket in the team's own cloud account. The files borrow the API's field names, with a few differences that include timing.

**When does the response window end?** Count from `created_at`. If Anthropic receives no valid response within 7 calendar days of it, the case closes with `status.reason.type` set to `window_ended`. A case with the team's response on record shows `responded`, and one that Anthropic ended earlier shows `ended_by_anthropic`.

**What changed since the last check?** Use `updated_at`. The filter `updated_at[gte]` returns cases that opened, closed or got a Safety Notice since the given time. Filtering by creation time fails here: it overlooks a closing or a notice that arrives after the first read, and a new case can slip past it.

**What about Safety Notices?** These messages from Anthropic are the reverse. They never change and have no `updated_at` or `order_by`. Poll `GET /v1/compliance/review/notices` with `created_at[gte]` and `order=asc`, remember the highest `created_at`, and match repeats by `id`.

**Will the API and the file agree?** Not exactly. In the API, `updated_at` also moves when a Safety Notice names the case, whereas the file's value moves only when Anthropic writes the file. The API keeps fractions of a second, as in `2026-11-23T18:42:07.106255Z`, and the file uses whole seconds. The file's `created_at` can also be slightly earlier.